**Require approval for each command and Require approval for each fetch**

**Require approval for each command** and **Require approval for each fetch** are settings on the Claude for Government Config page. Release 2026.09.22.1 updated their help text to state what happens with the settings off: Chat and Cowork fetch pages and run shell commands without asking. For shell commands in Chat specifically, running without asking was new since Claude Desktop 2.110.0.